**Is `Activity` an OpenTelemetry type? `using OpenTelemetry.Trace;` doesn't resolve it.**

*C#, propagating trace context to the Claude API over raw HTTP, no Anthropic SDK.*

`Activity` and `ActivitySource` live in `System.Diagnostics`, not in an OpenTelemetry namespace. The two propagation types, `TraceContextPropagator` and `PropagationContext`, come from `OpenTelemetry.Context.Propagation`. The statement that writes trace context into your request headers draws on both namespaces:

```csharp
using System.Diagnostics;                  // ActivitySource, Activity
using OpenTelemetry;
using OpenTelemetry.Context.Propagation;   // TraceContextPropagator, PropagationContext

new TraceContextPropagator().Inject(
    new PropagationContext(Activity.Current?.Context ?? default, Baggage.Current),
    request,
    (carrier, key, value) => carrier.Headers.Add(key, value));
```

Here `request` is the HTTP request that you send to the Claude API, and `Activity.Current` is the active span. The `System.Diagnostics` import also covers creating your own spans with `new ActivitySource("MyService")`.